**Self-hosted Claude Managed Agents: requesting access**

Self-hosted Claude Managed Agents is available on request, and the request goes to your Anthropic account team. Access is tied to a Claude Console organization. Someone who belongs to an organization that already has access signs in to the Claude Console at platform.claude.com and switches to that organization.